**`databricks-app-design`**

`databricks-app-design` is the skill in the Databricks plugin for Claude that handles user experience (UX) design for data screens in custom-code Databricks Apps built with AppKit/React. The screens it lists are KPI/overview pages, reports, charts, tables, and Genie/chat data assistants. Rather than stopping at abstract layouts, its designs are mapped to concrete AppKit components.